**What kinds of actions does auto mode in Claude Code actually watch for?**

Auto mode lets Claude work without routine approvals while a classifier model checks actions before they run. That classifier focuses on the actions you would want a person to step in and stop:

* Piping a download into a shell, as in `curl | bash`
* Deploys and migrations against production
* Force pushes that overwrite other people's work
* Sending sensitive data to external endpoints
* Actions that appear to be prompted by content Claude read, not by you

Treat this as good judgment and not a guarantee. The classifier can make mistakes, you can tune what it considers risky, and your organization can disable auto mode entirely, so absolute prohibitions belong in deny rules or hooks.